**On our Claude Opus 5 bill, thinking tokens look like the obvious thing to cut. Isn't disabling thinking the cleanest saving?**

Lowering effort is the better lever. On most tasks, Claude Opus 5 with thinking enabled at `low` effort performs better than Claude Opus 5 with thinking disabled, and the two cost about the same.

Disabling thinking also exposes you to two occasional artifacts in the visible output. The model may write a tool call as plain text where a structured `tool_use` block belongs, and it may leak internal XML tags such as `<thinking>`. Keeping thinking on is the primary mitigation for both. Leave thinking at its default (on), step effort down from the default `high` toward `medium` or `low`, and check quality on your own evals.